**Where can an admin see scan results?**

*I look after plugins for our Claude Enterprise organization. Members tell me about Caution and Blocked labels on their skills, and I'd like to see those results myself. Where do I look?*

Open **Organization settings**. If you manage your organization's plugins, results from skill and plugin security scanning show up in two places there. The first is the **Inventory** tab or the **Plugins** page, at https://claude.ai/admin-settings/skills?tab=inventory. The second is under **Requests**, at https://claude.ai/admin-settings/skills?tab=requests. While scanning is on, the **Inventory** tab also marks plugins from Anthropic and partner catalogs as **Not scanned**, since your organization's scan doesn't cover them.